A monorepo task may need only the API package, the shared package, and the root `.claude/` directory. To have Claude Code check out those three directories rather than the whole tree whenever it creates a git worktree, name them under `sparsePaths` in the `worktree` key of `.claude/settings.json`:

```json
{"worktree": {"sparsePaths": [".claude", "packages/api", "packages/shared"]}}
```

Merge this into the existing file instead of overwriting it. Keys that are already there, like `permissions.deny`, stay in place, and `worktree` sits next to them. Root-level files are checked out as well.